Fatima's company already routes Amazon Bedrock traffic through an internal server that checks each employee's Okta login and holds the AWS credentials itself. She wants the Claude desktop app to go through that server.

Identity provider sign-in in Claude Desktop on 3P fits this setup. It is meant for a proxy in front of Amazon Bedrock that validates tokens from an OpenID Connect identity provider, such as Microsoft Entra ID or Okta, and it requires Claude Desktop 2.7032.0 or later. Each user signs in with the identity provider. Claude Desktop then sends that user's token as `Authorization: Bearer` on every inference request to the proxy, whose address Fatima sets in `inferenceBedrockBaseUrl`. The proxy calls Amazon Bedrock with its own AWS credentials, and per-user identity is visible at the proxy. There is no per-device prerequisite.